**I expected a "list all files" call in the Compliance API so I could loop over everything and download it. Where is it?**

Files and artifacts in Claude Enterprise's Compliance API are downloaded by ID and aren't listed on their own. You collect the IDs from other responses:

* For chats, call Get chat messages and read the `files`, `generated_files`, and `artifacts` arrays on each message.
* For project-level uploads, use the project attachments endpoint.

The exception is List code artifacts, which returns its artifacts directly, including Claude Docs documents. For chat content, an export therefore pages through List chats, fetches each chat's messages, and downloads the IDs it finds there.